Multiagent orchestration and Outcomes are two features of Claude Managed Agents, Anthropic's fully managed harness for running Claude as an autonomous agent. Both entered beta on May 6, 2026. They were released under `managed-agents-2026-04-01`, the standard beta header that all Managed Agents endpoints had required since the product's beta launch on April 8, 2026.